After an update, a backend developer finds that his company's proxy rejects his Claude Code requests with a 401. His setup uses `ANTHROPIC_AUTH_TOKEN` together with a custom `ANTHROPIC_BASE_URL` that points at the proxy, and he has touched neither variable.

The likely cause is a header change in Claude Code 2.1.353 (December 18, 2026). For requests that combine `ANTHROPIC_AUTH_TOKEN` with a custom `ANTHROPIC_BASE_URL`, that release limited what fills the `x-api-key` header to three things: the `ANTHROPIC_API_KEY` variable, `apiKeyHelper`, or a custom header. If the proxy answers 401, the fix is to set one of those three. The environment variable is one way to do it:

```bash
export ANTHROPIC_API_KEY="<the key your proxy expects>"
```

With one of the three in place, the requests carry `x-api-key`.